**Finding verification in the attack surface analysis**

A finding in the attack surface analysis of the Claude Security plugin for Claude Code has to pass two steps. First, it needs a recorded trace through the code. Then a second agent, which is not given that trace, tries to prove the finding wrong. Only what the second agent confirms is reported as a finding. Those that were refuted and those that stayed unresolved are listed apart.